# Four plausible assumptions about Claude beta headers, corrected

Beta headers are the `anthropic-beta` values that enable beta features of the Claude API. Around Claude Managed Agents, which is in beta, several natural guesses about them turn out wrong.

**"Anything involving memory needs the memory header."** The header follows the endpoint. A request to a memory store endpoint uses `agent-memory-2026-07-22`. Attaching a memory store to a session is a session call, so it goes out under `managed-agents-2026-04-01` even though memory is the point of the request.

**"Vaults, Outcomes and Multiagent probably have headers of their own."** They share one. Outcomes, Multiagent, Vaults, Credentials and Deployments are switched on by `managed-agents-2026-04-01`, the value that also enables agents and sessions. The Managed Agents feature that has a separate header is Memory Stores.

**"The Files API is out of beta, so no file request needs a beta header."** The first half is correct, and ordinary Files API requests need no header. One request is different: `files.list` filtered by `scope_id`, which returns the files belonging to a Managed Agents session, requires `managed-agents-2026-04-01`.

**"An old header is either rejected or ignored."** Neither describes `files-api-2025-04-14` or `skills-2025-10-02`, the former beta values for the Files API and the Skills API. Both APIs have left beta and the values are unnecessary, yet a request that still includes one succeeds and receives its response in the old beta shape. A leftover header therefore changes what the response looks like without producing an error.